A design agency on Claude's Team plan has ended its contract with an asset-management vendor, yet the vendor's tool still appears in every employee's list of connectors. Rosa, an Owner, wants it gone for the whole company at once.

The tool is a custom connector, a remote MCP (Model Context Protocol) server added by URL for the organization. On Team and Enterprise plans, an Owner removes it, and the removal applies to everyone in the organization:

1. Go to **Organization settings > Connectors** (`https://claude.ai/admin-settings/connectors`).
2. Open the three-dot menu on the connector's row.
3. Select the removal option, such as **Remove from your team** or **Remove from your organization**, then confirm.

On Enterprise plans, a member whose custom role includes managing the organization's libraries can remove the connector too. Rosa's agency is on Team, so the job falls to an Owner.